Tseha, listed in the Claude marketplace, is read-only and scoped per project. Setup as its listing describes it takes two steps: the user connects Tseha and signs in. After that, the listing says, Claude automatically pulls the organization's standards, components and tokens whenever it helps with design or front-end work, which keeps AI-generated code consistent with the organization's system.